Changing the language of the Zoom Meeting SDK Web interface while the page is running takes three steps in the pattern given by the partner-built Zoom plugin's `zoom-meeting-sdk-web` skill. When the `language` selector fires its `change` event, the handler reads the chosen value into `lang`, loads it, reloads it, and finally re-renders. Those steps map to `ZoomMtg.i18n.load`, `ZoomMtg.i18n.reload` and `ZoomMtg.reRender`, the last of which receives an object:

```javascript
const lang = e.target.value;
ZoomMtg.i18n.load(lang);
ZoomMtg.i18n.reload(lang);
ZoomMtg.reRender({ lang });
```